**The `filesystem` entry under `mcpServers`**

The `filesystem` entry configures the Filesystem Model Context Protocol (MCP) reference server for Claude. It runs `npx` with three arguments: `-y`, the package name pinned to an exact version, and the path of the allowed files.

```json
{
  "mcpServers": {
    "filesystem": {
      "command": "npx",
      "args": [
        "-y",
        "@modelcontextprotocol/server-filesystem@2.4.1",
        "/path/to/allowed/files"
      ]
    }
  }
}
```

The npm page of the package shows the current version. Update the `@2.4.1` pin when a security fix is released, and note that it does not cover the package's dependencies.